Planning next quarter's budget, a knitting-pattern marketplace's developer assumes that 5,000 pattern-checking requests, all beginning with the same abbreviation guide, will pay the discounted rate for that guide every time after the first. The jobs go to Claude in bulk, and nobody needs instant answers.

The Message Batches API, which processes requests asynchronously, supports prompt caching, the feature that lets the API resume from a stored prompt prefix such as that guide. The budget assumption is the weak part. Requests in a batch can run concurrently and in any order, so cache hits come on a best-effort basis and some requests may miss.

The developer should turn caching on, leave room for misses in the estimate, and check `cache_read_input_tokens` and `cache_creation_input_tokens` in the responses to measure what happened. The 1-hour cache can help raise the hit rate.